PowerPoint presentations can be created, read, modified and exported from .NET code without Microsoft Office by using the DevExpress Presentation API. A skill for building applications on that API is among the contents of the DevExpress Office & PDF File API plugin in the Claude marketplace, where it is identified as `devexpress-office-file-api-presentation`.